**`/compact` versus `/rewind` in Claude Code**

`/compact` replaces the message history with a summary and builds a new prompt cache prefix. Running it at a natural break, such as between tasks, lets you choose when that overhead lands instead of waiting for auto-compaction to trigger mid-task. It pays off when the discarded context is no longer needed. `/rewind` suits a different case, a path you want to abandon entirely. It returns to an earlier turn by truncating the conversation back to a prefix that is already cached.